While tidying up grade files for a skill he maintains, a backend engineer considers labelling each check's fields `name`, `met` and `details`, which read naturally to him. He asks whether the labels are his to choose.

They are fixed. The skill-creator skill in Anthropic's claude-plugins-official repository saves each test run's grades to `grading.json`, and the expectations array in that file must use exactly three field names: `text`, `passed` and `evidence`. The skill rules out `name`/`met`/`details` explicitly, along with any other variants.

The reason is the eval viewer, the results page created by `eval-viewer/generate_review.py`, which depends on these exact field names. The engineer's files therefore need `text`, `passed` and `evidence`, whether a grader subagent wrote them or the grading was done inline.